**Q: I came back to Claude Code in VS Code after lunch and found a message about a summary "written while you were away." Did something break?**

Nothing broke. In the Claude Code VS Code extension's chat panel, and in the desktop app, you may see this notice:

```text
Compacted using a summary written while you were away · turn off with "idleCompaction": false in settings.json
```

It comes from idle compaction, the feature that compacts a long conversation you've stepped away from. Claude Code replaced the earlier part of the conversation with a summary, and Claude now works from that summary. No action is required, so you can carry on with your next message. The second half of the notice simply names the setting to change if you prefer to turn the feature off.